After rewriting the review prompt for an infrastructure-as-code checker, an engineer tries it on two pull requests, likes the output and prepares to ship. Two samples cannot show whether the new wording catches more bugs on Claude Opus 4.8.

The recommended practice is to iterate on code-review prompts against a subset of the team's evals or test cases, and to confirm that recall or F1 score actually improves. Recall is the share of real bugs that get reported, precision is the share of reports that are correct, and F1 combines the two. Measurement matters because prompt wording can move them in opposite directions: with conservative instructions, Claude Opus 4.8 typically shows higher precision while measured recall can fall. The engineer should run each revision on the subset and compare its scores.